Every time someone on Amara's nonprofit team asks Claude about the grant calendar or the volunteer handbook, they first copy paragraphs out of Google Docs and paste them into the chat. The pasted text goes stale, and people forget which version they grabbed.

Connecting Google Drive, Calendar, and Gmail to Claude Tag replaces that habit by letting Claude ground its answers in the team's documents. Claude can read documents, spreadsheets, calendar events, and email in any channel where the connector is on, using its own credential rather than a person's.

An admin goes to **Organization settings > Claude Tag > Claude's connectors**, clicks **Add**, and selects **Google Drive**, **Google Calendar**, or **Gmail**. A dedicated Google account is the right one to sign in with, because anyone in a channel where the connector is on can ask Claude to read whatever that account can see. Amara then shares the handbook folder with it.